**Security Center** is the heading of the page that opens from the **Security posture** item under **Organization settings** in claude.ai (https://claude.ai/admin-settings/security-center). The heading's name also appears in the command that disables the page, **Turn off Security Center**, found in the actions menu at the end of the header row. Using that command affects more than the page: the Compliance API's Security posture endpoint returns 404 for the organization until the page is turned on.